**Handling a missing report after a Managed Agents run**

When the expected output is not among a Claude Managed Agents session's files, the lookup `next(..., None)` returns `None`, leaving no ID to pass to the download call. The data analyst notebook in the Claude Cookbook guards against this case in Python: it stops before downloading and reports the names of the files that were found in `outputs`, the session-scoped list from the beta Files API. It does so by raising a `RuntimeError`.

```python
report = next((f for f in outputs.data if f.filename == "report.html"), None)
if report is None:
    raise RuntimeError(f"report.html not found. Files: {[f.filename for f in outputs.data]}")
content = client.beta.files.download(report.id)
```